Whether a customer's identity provider signs an identity assertion or Claude signs it, a connector's token endpoint sees one token format and performs one kind of exchange. The list of trusted signers is set per customer: every workspace, meaning that customer's tenant in the developer's product, trusts at least one issuer and may trust several. The two kinds are named identity provider-issued and Claude-issued, and they belong to Enterprise Managed Auth for Claude connectors on Team and Enterprise plans.